While designing a job that makes Slack match a repository, a developer at a weather data provider writes one rule for Claude's settings: send what differs and null everything undeclared. Two cases in the Claude Tag API (beta, Claude Enterprise organizations only) need their own branches.

**Reply mode.** This setting controls how Claude takes part in a channel. It can't be cleared, and a request that clears a stored one returns `400`. Omit it from the request unless the configuration declares one.

**Restricted runner pool.** This is an environment that only some members may use and that an organization owner chooses in claude.ai. If the API refuses the environment with `runner_pool_restricted`, send the other settings again without it and report the difference to an owner. The resend is needed because the API stores none of a request's settings when it rejects one.